**I lose track of time chatting with Claude and suddenly the afternoon is gone. Can it tell me when I've been at it too long?**

A break reminder is the Claude feature for that. You choose an amount of daily time with Claude, and once you have spent that much in a day, Claude gives you a gentle nudge. The reminder is not a hard lock, so if you are in the middle of something you can keep going. Break reminders are optional and are in beta on Free, Pro, Max, and Ultra plans. Turn one on from Claude on the web or Claude Desktop, in Settings > Wellbeing (Settings > Time and focus in the older Settings layout).